Endpoint rate limits for Claude Managed Agents (beta) are defined by three properties. Their scope is the organization, their unit is requests per minute, and they are divided by type of operation. Create endpoints, such as those for agents, sessions and environments, have one limit: 300 requests per minute. Read endpoints, such as retrieve, list and stream, have another: 1,200 requests per minute. Organization-level spend limits and usage-tier rate limits also apply.